**Third Bridge in the Claude marketplace**

Third Bridge is a plugin listed in the Claude marketplace on claude.com. Its tagline is "Expert-led enhanced insights", and its purpose is to bring context and insights from industry experts into financial and business analysis carried out with Claude. The listing page carries an "Add to Claude" link.

The material behind the plugin is Third Bridge's Library, a collection of expert content and data. Third Bridge calls this Library best-in-class and substantial. Those adjectives are the company's own description of its holdings. Users query the Library through the plugin, and the stated aim of doing so is to extract information that is high in quality and reliable.

Third Bridge refers to the connection between a language model and its database as its MCP. By the company's account, the MCP instructs large language models (LLMs), systematically and securely, to query insights from the Third Bridge database into their systems. The company names two benefits that follow from this arrangement: workflows are streamlined, and output is improved. Both are claims made by Third Bridge.

In short, the plugin has a subject area, which is financial and business analysis; a body of content, which is the Library of expert material and data; and a mechanism, which is the MCP that directs LLMs to the Third Bridge database.